Whether a rise in card declines comes from upstream or from the shop itself can be estimated by slicing the numbers. When only one payment processor shows the spike, the cause is probably upstream. When every slice across processor, card network and region shows it, the shop's own systems are the likelier cause. This approximate test is the Scope step, placed first among the checks in the fictional example reference `references-card-declines.md` in Anthropic's oncall-kit repository.